Where a test is defined in Anthropic's claude-cookbooks classification evaluation depends on whether its conditions vary. A condition that holds the same for every test case goes in Promptfoo's configuration file, `promptfooconfig.yaml`. A condition that differs from row to row is written alongside the data, which matches the data from the notebook `guide.ipynb`. Both that data and the row-specific test are in `dataset.csv`.